Mei, a product designer, had published a mockup that a client outside her company could view. She had already told Claude Code it was allowed to update her work without asking, yet a confirmation appeared when Claude tried to revise the shared mockup.

This is deliberate behavior from Claude Code 2.1.323. An allow rule normally lets an action go ahead without a prompt. Artifact updates now ask first even under such a rule in two situations: when people outside the user's organization can see the artifact, and when Claude can't check who can see it.

Mei's client sits outside her organization, so the first condition applies and she is asked before the update. She would see the same prompt on an artifact whose audience Claude was unable to check.